After an organization registers the Entra client app that Claude Desktop on 3P signs in as, that app still needs a permission on Anthropic's connector app for the remote Microsoft 365 connector. Typing `Anthropic`, or pasting the connector app ID, under **API permissions → Add a permission → APIs my organization uses** finds the right API. The administrator adds one delegated permission there and then chooses **Grant admin consent** for the organization. That permission is named `access_as_user`.